**"Knowledge wiki" and "Dreaming": two dynamic workflow examples**

"Knowledge wiki with a dynamic workflow" is a quickstart on GitHub in which a workflow run builds a wiki in a memory store from source documents. "Dreaming with a dynamic workflow" is a Claude Cookbook recipe whose run distills past session transcripts into a memory store. Both are complete examples of dynamic workflows in Claude Managed Agents (beta), the feature where an agent writes a program that runs many agents in the background. The feature relies on the `multiagent_20261001` type, which isn't available on Amazon Bedrock.